**`cache_control` on a tool defined by value**

`cache_control` marks a prompt cache breakpoint. For a tool whose full definition arrives in a mid-conversation system message on the Claude Messages API (beta header `inline-tools-2026-09-15`, models that support mid-conversation system messages), it has two possible homes: the `tool_addition` block or the `definition` inside it. Use one of them, not both. The marker counts toward the request's breakpoint limit. A deferred definition, one with `defer_loading: true`, can't carry `cache_control`.